# Decision guide: choosing a compliance review method in the Go SDK

The Anthropic Go SDK (anthropic-sdk-go) groups its beta compliance review calls under `client.Beta.Compliance.Review`. Three resources live there: cases (`anthropic.BetaComplianceReviewCase`), notices (`anthropic.BetaComplianceReviewNotice`) and items (`anthropic.BetaComplianceReviewItem`). Each supports a different set of operations.

**When you want to see which cases exist,** call `Cases.List(ctx, params)` with `anthropic.BetaComplianceReviewCaseListParams`. It requests GET /v1/compliance/review/cases and returns `*pagination.PageCursor[anthropic.BetaComplianceReviewCase]`.

**With a case ID in hand,** call `Cases.Get(ctx, caseID, query)` with `anthropic.BetaComplianceReviewCaseGetParams`. The request is GET /v1/compliance/review/cases/{case_id}, and the result is `*anthropic.BetaComplianceReviewCase`.

**To answer a case,** use `Cases.Respond(ctx, caseID, params)` with `anthropic.BetaComplianceReviewCaseRespondParams`. This is the one POST among the review methods: POST /v1/compliance/review/cases/{case_id}/respond. It returns `(*anthropic.BetaComplianceReviewCase, error)`.

**For notices,** listing is the only option. `Notices.List(ctx, params)` takes `anthropic.BetaComplianceReviewNoticeListParams`, calls GET /v1/compliance/review/notices, and returns `*pagination.PageCursor[anthropic.BetaComplianceReviewNotice]`. No method fetches one notice by ID.

**Items work the other way around.** `Items.Get(ctx, itemID, query)` is their sole method, so an item ID is required. It takes `anthropic.BetaComplianceReviewItemGetParams`, calls GET /v1/compliance/review/items/{item_id}, and returns `*anthropic.BetaComplianceReviewItem`.

| Resource | Get by ID | List | Other |
|---|---|---|---|
| Cases | yes | yes | `Respond` |
| Notices | no | yes | none |
| Items | yes | no | none |

```go
reviewCase, err := client.Beta.Compliance.Review.Cases.Respond(ctx, caseID, respondParams)
```